Suppose the judge in `/math-proof:siege` (math-proof plugin) proves its goal, moves up to a stronger statement, and a worker then disproves the stronger statement. The run's outcome remains the earlier, proved result. The judge writes a "REFUTED: [GOAL] …" ledger line that names the file containing the disproof, places the previously proved goal again beneath it, and concludes on that proved goal. No verify queries are sent to check the disproof, because the audit rule covers goals the run may conclude on, and that excludes a refuted raised goal.